`toolRunner()`, called as `anthropic.beta.messages.toolRunner()` in the Anthropic TypeScript SDK, runs tools for Claude and passes back their results. When one of its tools was created by `mcpTools()`, the beta helper that converts Model Context Protocol (MCP) tools, and that tool returns a value the Claude API doesn't support, the runner sends Claude a tool result with `is_error: true`. It does this instead of throwing `UnsupportedMCPValueError`. Resource links and unsupported MIME types are examples of such values.